MCP wrapping, in Claude Managed Agents (beta), means declaring a private Model Context Protocol (MCP) server's tools as custom tools and letting your self-hosted sandbox worker call the server. It removes the need for inbound connectivity: nothing outside your network has to reach the server. It does not keep the tool traffic entirely in your network. Anthropic receives the tool definitions you declare on the agent, the input of each call, and the result that the worker posts back after the server responds.